Visual continuity across the cuts of a talking-avatar promo depends on keeping the outfit, the location and the light constant. A new camera angle, a different framing or a changed facial expression is acceptable between segments, while a change of wardrobe, setting or lighting breaks the continuity. This rule comes from the UGC video pipeline in the QuickDesign skill, which assembles such videos from multiple Seedance 2.0 segments.